Kenji shows his rate-limit usage and prompt cache state in the bar beneath his Claude Code prompt. He assumed the figures would go stale once a limit window rolled over while he was away from the keyboard, so he planned to add a fast timer solely to catch those moments.

Claude Code's status line, the bar that displays a configured script's output, already covers both cases. Claude Code re-runs the script when a rate-limit window in the data the script last received reaches its `resets_at` time. It also re-runs the script when a warm prompt cache in that same data reaches its `expires_at` time.

Both triggers depend on the JSON that Claude Code last sent to the script on stdin, so they fire for windows and caches present in that data. For those two moments, Kenji can leave `refreshInterval` unset.